A tool for amateur astronomers has an agent install image-processing packages and stack telescope photos into working files. Fearing that everything vanishes when the agent pauses, the developer begins each follow-up message with instructions to reinstall the packages and rebuild the files.

Claude Managed Agents (beta) already saves that work. When a session goes idle, the platform checkpoints its sandbox, the environment in which the agent works. The checkpoint preserves the full sandbox state: the filesystem, the installed packages, and any files that the agent created. A follow-up `user.message` event sent a few days later can simply ask for the next step.

The limit is time. Sandbox state is preserved for only 30 days, counted from when the sandbox is created, and activity does not extend the window. A sandbox used every evening expires on the same schedule as one left untouched.